**Can usage data confirm which geo served each Claude model?**

*We set data residency controls last week and I'm curious whether the traffic went where we configured it.*

Yes. The `inference_geo` dimension of `/v1/organizations/usage_report/messages` tracks data residency controls and lets you verify geographic routing across the organization. Group by geo and by model for a daily breakdown:

```bash
curl "https://api.anthropic.com/v1/organizations/usage_report/messages?\
starting_at=2026-02-01T00:00:00Z&\
ending_at=2026-02-08T00:00:00Z&\
group_by[]=inference_geo&\
group_by[]=model&\
bucket_width=1d" \
  -H "anthropic-version: 2026-10-21" \
  -H "x-api-key: $ANTHROPIC_ADMIN_KEY"
```

Expect `"not_available"` in that dimension for models released before February 2026, meaning those prior to Claude Opus 4.6 and Claude Sonnet 4.6. This endpoint is part of the legacy Usage and Cost API for Claude Console organizations and requires Admin API credentials; the beta Usage and Cost Analytics API is intended for new integrations.